In Anthropic's Engineering plugin (anthropics/knowledge-work-plugins), the `/architecture` skill lays out an Architecture Decision Record (ADR) under six headings in this order:

```markdown
## Context
## Decision
## Options Considered
## Trade-off Analysis
## Consequences
## Action Items
```

Context describes the situation and the forces at play. Decision states the change being proposed. After Options Considered, Trade-off Analysis gives the key trade-offs between options with clear reasoning. Consequences comes next, and Action Items closes the record as a numbered checklist of implementation steps and follow-ups.